**How do I switch individual browser actions on or off in the Anthropic SDK browser toolset? Must I spell out the whole list?**

Use the driver's `configs` option, and no, the full list isn't needed. The browser toolset, in beta in the Python and TypeScript SDKs, is made of members: individual tools such as `navigate`, `get_page_text` and `read_console`. `configs` holds settings per member, keyed by member name, and should mention only the ones you're changing.

For a Python driver class called `MyBrowser`, turning off one member takes one entry:

```python
browser = MyBrowser(backend, configs={"navigate": {"enabled": False}})
```

TypeScript takes the same setting as `configs: { navigate: { enabled: false } }` in the options object passed to the constructor.